**Which skill, plugin, or subagent is driving Claude Code spend?**

An administrator who wants to know where Claude Code spend goes can group exported OpenTelemetry data by `skill.name` for skills, `plugin.name` for plugins, and `agent.name` for subagent types. The same data shows how usage trends across teams or individuals and which sessions use the most, so those sessions can be optimized. The metric that carries this information is `claude_code.cost.usage`. It reports approximate figures only, so official billing amounts must come from billing data rather than from the metric.